Projection assumptions are informed by five historical trends: revenue CAGR, margin progression, OpEx leverage, working capital patterns and CapEx as a percentage of revenue. The history is 3-5 years of actuals, placed in columns ahead of the projected years on the Income Statement, Cash Flow Statement and Balance Sheet tabs. According to a Step 1 note, the assumptions themselves appear as blue text inputs within each tab rather than on a tab of their own. This layout is set by Task 2 of the initiating-coverage skill in anthropics/financial-services.